`invalid_request_error` is the error that a request in a Claude API Message Batch receives when it's marked for a Linked billing customer to pay. Linked billing is a beta feature that charges requests to a customer's own Claude organization, and batches don't support it. The marked request is refused, and its result comes back as `errored`. Neither your organization nor the customer's organization is billed for that request.